**Briefing: the empty callbacks in the Zoom plugin's Linux BotDelegate**

The Zoom plugin in anthropics/knowledge-work-plugins includes a Linux example of a bot joining a Zoom Video SDK session. Its `BotDelegate` class derives from `IZoomVideoSDKDelegate`, the SDK interface whose virtual methods receive session events. Apart from the handlers that it declares for session, user, password, host and raw audio events, the class fills in the required callbacks with stubs, which are overrides whose body is empty (`override {}`). These reach from sharing and live streaming through phone invites, camera control and multi-camera streams to canvas subscription failures.

*Chat and command channel.* Three stubs concern chat: `onChatNewMessageNotify`, `onChatMsgDeleteNotification` and `onChatPrivilegeChanged`. Two more concern the command channel:

```cpp
virtual void onCommandReceived(IZoomVideoSDKUser*, const zchar_t*) override {}
virtual void onCommandChannelConnectResult(bool) override {}
```

*Live transcription.* Five callbacks are left empty here. Four share a prefix: `onLiveTranscriptionStatus`, `onLiveTranscriptionMsgReceived`, `onLiveTranscriptionMsgInfoReceived` and `onLiveTranscriptionMsgError`. The fifth is `onOriginalLanguageMsgReceived`, which takes the same `ILiveTranscriptionMessageInfo*` argument as `onLiveTranscriptionMsgInfoReceived`.

*Recording.* The stub `onCloudRecordingStatus` has two parameters, a `RecordingStatus` and an `IZoomVideoSDKRecordingConsentHandler*`. Its neighbour in subject, `onUserRecordingConsent`, takes an `IZoomVideoSDKUser*`.

*Network and security.* Proxy events go to `onProxyDetectComplete()`, which has no parameters, and to `onProxySettingNotification`. The certificate callback is `onSSLCertVerifiedFailNotification`, and the one for a user's video network status is `onUserVideoNetworkStatusChanged`.